Aisha's skincare shop had no lavender soap on the shelf for part of last month, so her sales export shows a run of zeros. She also has a shipment on the way. Two rules in the inventory-planner skill, from Anthropic's small-business plugin, cover her case.

First, Claude must not treat an out-of-stock period as zero demand. The skill calls it suppressed demand that "biases everything downstream," and warns that counting it as zero is how an item gets under-ordered forever. Claude excludes such a period from the sales baseline where it can be identified.

Second, Claude must never size a reorder without subtracting stock that is already inbound. Aisha's incoming shipment comes off the recommended quantity. The skill's warning is that double-ordering a slow item is how a business ends up with three years of it.